"The AI investment firm," a guide from Anthropic, addresses multi-manager firms as part of its control on access. At these firms, according to the guide, skills and memory are kept separate for each pod, meaning each of the firm's separate investing teams. The point appears alongside the guide's rule that every agent gets only the access its task needs, set by team and business unit.